Having both a Foundry API key and a Foundry access token available forces the `ant` CLI to choose one for Claude in Microsoft Foundry. When the two are environment variables (`ANTHROPIC_FOUNDRY_API_KEY` and `ANTHROPIC_FOUNDRY_AUTH_TOKEN`), the token wins, as it does in Claude Code, and a note is printed. A credential that arrives on standard input beats the other one. Piping a key requires `--foundry-api-key-stdin`, and piping a token requires `--foundry-auth-token-stdin`.